Banks, wealth managers, and financial services companies received an invitation from Anthropic on November 5, 2026, to help shape a way for Claude to work alongside licensed professionals and regulated firms that people trust. In Anthropic's view, that pairing serves people best for bigger money decisions, and the company said it was exploring how to enable it in Claude. The invitation came with the announcement of Personal Finance in Claude, which Anthropic called a first step.